An engineering manager at a ticketing company uses Rootly and spends her week moving between pager alerts, release decisions, shift schedules and post-outage write-ups. She wants to know whether Claude can help with that whole range of operational work or only with one piece of it.

The Rootly plugin, listed in the Claude marketplace on claude.com, is aimed at the full range. Its listing describes it as covering "Incident response, alert triage, deploy checks, service health, on-call, communications, and retrospectives." Those seven areas match her week closely, from judging an alert or a proposed release to drafting updates during an outage and reviewing it afterward. To get it, she opens the plugin's page at claude.com/marketplace/plugins/rootly-rootlyhq and selects Add to Claude.